**Starting out with self-hosted Claude Managed Agents. One agent run needs tight network rules and another needs more resources. Is there a deployment layout for that?**

Use the sandbox-per-session pattern. In Claude Managed Agents (beta), a session is a stateful resource that receives messages, and a self-hosted sandbox is where that session runs on your infrastructure. Under this pattern, a fresh sandbox is launched for every session. Each of those sandboxes can have a filesystem of its own, its own resource limits, and its own network controls, so your two runs can be configured separately. It's one of several deployment patterns for self-hosting, and it's the one to choose when you want those three things to be settable for each session.